**The `allow` echo can queue behind a turn's earlier calls**

The server's echo of an `allow` is the stream signal, in Claude Managed Agents, that a custom tool call you approved through `user.tool_confirmation` is still open and can be run. It isn't always immediate: the echo can wait for calls that came earlier in the same turn. A client should keep answering those earlier calls and not hold them back until the echo shows up.